# How to order Zoom Meeting SDK calls in a React Native app

The Zoom plugin is a partner-built Claude plugin for planning, building and debugging Zoom integrations, kept in the anthropics/knowledge-work-plugins repository on GitHub. Its Meeting SDK material for React Native recommends a runtime flow of six steps. Follow them in this order.

1. **Wrap the tree.** As the app bootstraps, wrap its tree with `ZoomSDKProvider`. This comes before any other step in the flow.
2. **Initialize once.** Run `initSDK` a single time. It takes `jwtToken`, `domain` and logging options.
3. **Check readiness.** Call `isInitialized()` before any meeting action.
4. **Enter the meeting.** Depending on the user's choice, call `joinMeeting` or `startMeeting`.
5. **Let the session run.** The native Meeting SDK UI/session runs at this point.
6. **Clean up.** Call `cleanup()` when the app shuts down or the user logs out.

Two of these steps have a timing that is easy to misplace. The plugin lists `initSDK` as a call that runs once, after the tree has been wrapped and ahead of the user's choice between joining and starting. For `cleanup()`, the plugin names two occasions, app shutdown and logout, and places the call at the very end of the flow.

A short way to remember the order is provider, initialization, check, entry, session, cleanup: `ZoomSDKProvider` opens the lifecycle and `cleanup()` closes it.